Multiply 3004 by 100 and add 11, and you get `300411`. That arithmetic, `class_uid * 100 + activity_id`, produces `type_uid` on Open Cybersecurity Schema Framework (OCSF) 1.6.0 events mapped from Anthropic Compliance API Security posture activities. For attestation activities, which use class 3004, `300411` means Deactivate (`activity_id` `11`) and comes from the `action` value `lapsed`. Likewise `300404` means Delete (`4`), from `cleared`, and `300401` means Create (`1`), from `attested`.